Seven platforms out of eight is the reach of one Sonnet model for Claude's computer use tool. It can control a desktop outside beta on both Microsoft Foundry offerings (hosted on Anthropic, hosted on Azure), both Claude Models on Google Cloud offerings (Anthropic managed, Google managed), the Claude API, Claude Platform on AWS and Amazon Bedrock (bedrock-runtime). That model is Claude Sonnet 5.6, and its single gap is Amazon Bedrock, where Claude Sonnet 5.5 and Claude Sonnet 5 are the listed Sonnet models.